**The file is there, but it won't run**

Elif, a platform engineer at a ticketing company, opens a shell in her new container image and confirms that the agent's executable sits exactly where it should. The service still cannot start it.

Her service uses the Claude Agent SDK, which launches the Claude Code CLI as a subprocess when `query()` is called. The CLI can be present in an image and still fail to launch. Claude Code can't start from a binary that doesn't match the container's architecture or its libc, the C library the container uses. It also can't start from a file that lost its execute permission in the image build.

Elif compares the binary with the container's architecture and libc, then checks whether the file kept its execute permission through the build.